Whether overtime back pay uses a 0.5× or a 1.5× multiplier depends on one question in Anthropic's employment-legal plugin: if straight time was already paid for the overtime hours, the premium is 0.5×, and if not, it is 1.5×. The underlying regular rate counts non-discretionary bonuses, commissions and shift differentials as §207(e) inclusions. Liquidated damages come under §216(b), and the limitations period under §255(a) runs 2 years, extending to 3 when willful. The termination-review skill attributes this method to the regular-rate scaffold in `wage-hour-qa` Step 2a.